Async tools on the Claude Messages API, where a slow call is answered with `status: "running"` and completed later, place the bookkeeping on the application. The API holds no connection open during a wait, measures no timeout, and gives no report of which calls are running. Its only knowledge of a call's state comes from the conversation. Four jobs therefore fall to the application: running the work, tracking the running calls, waiting, and sending each result when it's ready.